To use auto-fix from a Claude Code cloud session on your future GitHub pull requests in a repository where PR Steward works for you, set your own PR Steward option to **Off**. Consider the reach of that choice first. **Off** applies to your pull requests across all repositories, including those where you didn't want auto-fix. Pull requests already being watched take one more step, which is stopping PR Steward on each.